**No backup key yet. How do I create one?**

*I'm preparing to upgrade self-hosted Claude Managed Agents and I've never used `age`.*

The backup key is a key pair that encrypts the database dump. Generate it with two commands:

```bash
age-keygen -o cma-backup.agekey
age-keygen -y cma-backup.agekey > cma-backup.agepub
```

The first line creates the private key, `cma-backup.agekey`. The second writes the matching public key to `cma-backup.agepub`.

The two files are handled differently. Store the private key apart from your backups, and don't lose it, because you can't restore without it. Leave the public key in your current directory, where the backup command reads it. If you already have a backup key, skip these commands.